**Q: Newcomer question: I created a `TracerProvider`, but how does my Anthropic Python client find out about it?**

You have two ways to connect them. The first is to register the provider with OpenTelemetry and then create an ordinary client with no tracing arguments:

```python
from anthropic import Anthropic
from opentelemetry import trace

trace.set_tracer_provider(provider)
client = Anthropic()
```

If you go this way, register the provider before the first call that should be traced.

The second way names a specific provider on the client, using the `tracer_provider` key of the `open_telemetry` option:

```python
client = Anthropic(open_telemetry={"tracer_provider": provider})
```

In both snippets, `provider` is the tracer provider you created. Use the second form when a particular client should use a particular provider.